`thinking: {type: "disabled"}` turns thinking off for Claude Opus 5 on the Claude API, but only at certain effort levels. The API accepts it when `effort` is `high` or below and returns HTTP 400 when `effort` is `xhigh` or `max`. Leaving the `thinking` parameter out is not an equivalent way to disable it: Claude Opus 5 has thinking on by default, so an omitted parameter runs adaptive thinking.

An accepted combination for Claude Opus 5:

```json
{
  "thinking": {"type": "disabled"},
  "output_config": {"effort": "high"}
}
```